**Fail open: the default spend check behavior**

Fail open is how a Claude apps gateway behaves by default when it can't complete its spend check, the lookup that compares a developer's spend with their cap. That check queries Postgres with a two-second timeout. If the store is unreachable or the query times out, three things happen: the request proceeds, the gateway logs warnings, and the response leaves out the `anthropic-ratelimit-unified-*` headers. Administrators can choose the opposite behavior, fail closed, with `enforcement.fail_closed_on_error: true`.